**Q: I'm about to build my first Claude Code plugin and I heard Anthropic publishes a skill that explains the layout. Which one is it, and when does it apply?**

That is the plugin-structure skill, version 0.1.0, part of the plugin-dev plugin in Anthropic's GitHub repository anthropics/claude-plugins-official. Its description says it should be used when a user asks to create or scaffold a plugin, understand plugin structure, organize plugin components, set up `plugin.json`, use `${CLAUDE_PLUGIN_ROOT}`, add commands, agents, skills or hooks, or configure auto-discovery. The description also covers users who need guidance on plugin directory layout, manifest configuration, component organization, file naming conventions or best practices for Claude Code plugin architecture. A request to create a first plugin matches that description directly.